**What does the Claude API actually do to find a prompt cache hit? If my breakpoint misses, will it detect the unchanged text earlier in the prompt and cache that for me?**

It won't. On every request, the system first hashes the prefix ending at your breakpoint (the block with `cache_control`) and looks for a cache entry with that hash. On a miss, it steps back a block at a time and tests the prefix hash at each earlier position against the cache. This backward search is called the lookback.

What the lookback hunts for is entries that previous requests wrote. It has no notion of stable content, so unchanged text behind the breakpoint yields a hit only where an earlier request already wrote an entry.